**Q: When subscribing to raw audio in a Zoom meeting bot, I believe the `true` passed after the delegate means mixed audio. Do I have that right?**

You do. Step 4 of the Meeting SDK Bot (Linux) guide, in the partner-built Zoom plugin of the anthropics/knowledge-work-plugins repository, comments that argument as `true = mixed audio`. The call chain runs from the meeting service to the audio controller to the audio helper, and the first argument is an `IZoomSDKAudioRawDataDelegate`, the delegate through which PCM data arrives:

```cpp
IZoomSDKAudioRawDataDelegate* audioDelegate = new MyAudioDelegate();
SDKError audioErr = meetingService->GetMeetingAudioController()
    ->GetMeetingAudioHelper()
    ->subscribe(audioDelegate, true);  // true = mixed audio
```

On success the sample logs `[AUDIO] Subscribed to mixed audio`.